A Pending result from `axt-verify` means the event's index in the Access Transparency transparency log (beta) is beyond the latest published checkpoint. For a short time after an event appears, that is normal. `axt-verify run` does not fail the event at first. It records it, verifies it on a later run once a checkpoint covers the index, and fails it only if the wait goes past 24 hours.